**Q: I've seen the draft and comment tools in Typefully's integration for Claude. Anything there for engagements, social sets, or LinkedIn?**

Yes, all three appear among the 24 tools in the Typefully listing on Claude's marketplace. The engagement tools are `create_engagement`, `list_engagements`, `get_engagement_parent`, and `engagements_detach_engagement`. Two tools have "social set" in their names: `list_social_sets` and `get_social_set_details`. One is named for a specific platform, `linkedin_resolve_linkedin_organization_from_url`, and LinkedIn is among the six networks that this social media scheduler covers, with X (Twitter), Substack, Threads, Bluesky, and Mastodon. The list also includes `get_me`, which brings this group to eight tools.